**Routing Office add-in requests through a proxy you choose**

An organization that wants the Claude for M365 add-ins to send requests through its own gateway, then onward to Anthropic, Amazon Bedrock, Vertex AI, or Azure, can place a proxy in the LLM gateway connection path. One option comes with example configurations from Anthropic, offered for information and liable to fall out of date. Those examples are not an endorsement: the proxy comes from a third party, and Anthropic neither maintains it nor audits its security or functionality. That proxy is LiteLLM.